A lower effort level on the Claude API is a trade: the model gives up some capability and spends fewer tokens. Effort is the setting that controls how many tokens a Claude model uses for thinking, text and tool calls. With fewer tokens to write, each call ends sooner. Output speed, the rate at which tokens are produced, stays about where it was, so the time saved comes from writing less.